**My hourly scheduled agent keeps starting a few minutes after the time in `upcoming_runs_at`. Is the scheduler broken?**

It's working as designed. In Claude Managed Agents (beta header `managed-agents-2026-04-01`), a scheduled deployment runs an agent on a cron schedule, and `schedule.upcoming_runs_at` lists the fire times exactly as you configured them. Actual execution is jittered to spread load. The jitter is up to 15% of the interval between runs, with a floor of 5 seconds and a cap of 9 minutes. For an hourly schedule, 15% of 60 minutes is 9 minutes, so a run can start up to 9 minutes late. Use `upcoming_runs_at` to confirm that your cron expression parsed as intended, and don't set a downstream deadline that assumes the run begins at the listed timestamp.